**What comes back when an Update Compliance Settings call succeeds? I'm writing the parser now.**

A successful call to the Claude API's `POST /v1/organizations/compliance_settings` endpoint returns HTTP 200 with an `OrganizationComplianceSettings` object. After a request that enables the Compliance API, the body looks like this:

```json
{
  "state": {
    "type": "enabled"
  },
  "type": "compliance_settings"
}
```

In this example the top-level `type` is `compliance_settings`, and `state` shows that the Compliance API is enabled. Parse `state` as an object: the response always uses that form, even if your request sent the string shorthand `"enabled"` or `"disabled"`.